A backend developer already sends telemetry from her services to a central collector. Asked to bring Claude Code into the same pipeline, she assumes she will have to learn a vendor-specific set of options or write a small forwarding script.

The names she knows already work, because Claude Code supports the standard OpenTelemetry exporter environment variables:

- `OTEL_METRICS_EXPORTER`
- `OTEL_LOGS_EXPORTER`
- `OTEL_EXPORTER_OTLP_ENDPOINT`
- `OTEL_EXPORTER_OTLP_PROTOCOL`
- `OTEL_EXPORTER_OTLP_HEADERS`
- `OTEL_METRIC_EXPORT_INTERVAL`
- `OTEL_RESOURCE_ATTRIBUTES`

Signal-specific variants of these are supported too. She should watch where she sets them: `CLAUDE_CODE_ENABLE_TELEMETRY` and any variable that turns on export, chooses its destination, or captures content belongs in her shell, user settings, or managed settings. Claude Code ignores those in project and local settings, apart from off values.